**Decide the purpose before clicking through**

Before a veterinary clinic chain connects its AWS account to Anthropic, its lead developer wants to know which setup choices are hard to undo. One of them is a short question about purpose.

The connection is made in Anthropic's Verification Portal, which turns the AWS account into a linked cloud account. For an AWS account or a Google Cloud project, the portal can ask what the account is used for, and it offers two answers: **Internal use** and **Customer use**. The choice has consequences, because some access levels work only with **Internal use**. It also sticks: switching to the other answer afterward takes Anthropic support.

The developer therefore confirms who uses the account's workloads before answering. A company that has both uses keeps them in separate accounts.